With five tasks running at once, a game developer typed "also handle the empty save file case" into the main conversation. He meant it for the inventory bug fix, but the note never reached that task.

He is using Projects in Claude Code, in public beta on Pro, Max, Ultra, Team, and Enterprise plans. A project has one conversation where Claude routes messages, plus a thread for each task. A follow-up written in the project conversation reaches a given thread only when Claude matches the follow-up to that thread. A message written in the thread's own message box goes straight to it, with no matching step.

To make sure the instruction lands, he clicks the inventory thread in the conversation or its row in the **Threads** tab. It opens in the Overview pane, and he writes the note in that thread's message box.